A switch statement that throws on its default case is the wrong shape for permission-audit code in Claude Managed Agents. A client can meet a `type` or `reason_code` it has never seen, and it should tolerate that: handle known codes such as `'high_risk'` and `'indeterminate'` with specific branches, and let anything else pass through to the log. Both values come from `event.evaluation` on the tool-use event, which is the object to record for auditing.